Client code that retries Claude Messages API calls needs to know what went wrong and how long to pause. For the first, a rate limit response says which per-minute limit of the model class was passed: requests, input tokens or output tokens. A sharp rise in usage is another possible cause, enforced by ramp limits. For the second, the client should check whether the 429 response includes `retry-after` and, if it does, hold off for that many seconds.